How does a Rust program declare that the file it is sending to the Claude Files API is a PDF? It states the media type, `application/pdf`, on the upload value before sending it. The Anthropic Rust SDK expresses this as a chained call named `content_type`, placed on the `Upload` ahead of `client.files().upload(...)`:

```rust
use anthropic::Upload;

let upload = Upload::from_path("report.pdf").await?.content_type("application/pdf");
let file = client.files().upload(upload).await?;
```

The same `content_type()` call applies whether the `Upload` came from a path on disk or from bytes in memory through `Upload::from_bytes`.